The Voltn connector for Claude ties access to individual accounts on Voltn, a European file sharing and collaboration platform. According to its marketplace listing, each user signs in with their own Voltn account through OAuth. The listing adds that every action the connector takes runs with that user's existing permissions.